**Q: When the Code Modernization plugin says the new code matches the old, isn't that just the model vouching for its own work?**

No. The plugin builds its proof from evidence that a script can check, not from the model's opinion. The README of this Claude Code plugin gives the reason: "Modernization fails quietly." New code passes the tests someone wrote and then differs on the inputs nobody thought of.

The proof comes from `modernize-verify <name>`, which runs after a build, ideally in a fresh session. It redoes the work instead of trusting the notes that the build left behind, and it ends with one verdict per module.